The completed version of a PDF form without fillable fields is produced by adding annotations to the document, using the entries recorded in `fields.json`. In the PDF skill of the research-agent demo in anthropics/claude-agent-sdk-demos, FORMS.md places this at the end of the workflow as Step 4, after the bounding boxes have been validated. From the directory where FORMS.md lives, the command below passes the original PDF, the `fields.json` file and a destination path to the script `fill_pdf_form_with_annotations.py`:

```
python scripts/fill_pdf_form_with_annotations.py <input_pdf_path> <path_to_fields.json> <output_pdf_path>
```